**What a Claude Code plugin hint has to state**

A CLI recommending its official-marketplace plugin to Claude Code must supply a protocol version, a hint kind and a plugin identifier, and none can be omitted. The version can only be `1`, the kind can only be `plugin`, and the identifier is written as `name@marketplace`, for example `example-cli@claude-plugins-official`. Double quotes are optional, though whitespace isn't allowed in a value left unquoted. These three pieces go in the `v`, `type` and `value` attributes of the `<claude-code-hint />` tag.